**I'm reading our gateway logs for Claude Desktop and see one-hour cache lifetimes in most Claude tab requests, but five minutes in a few. Is the gateway mangling something?**

Not necessarily. In the Claude tab of Claude Desktop on 3P (third-party), the main conversation's `cache_control` breakpoints, the markers used for prompt caching, ask for a one-hour lifetime:

```json
"ttl": "1h"
```

There is an exception in Claude Desktop 19.28495.1 or later. A run that a scheduled task's schedule starts can ask for five minutes for the conversation, while still asking for an hour for the tools and the system prompt. A mix of lifetimes in such a run can therefore come from the app itself. The LLM gateway should forward these fields, or translate them for the upstream provider.